Which address should you list for a machine that sits inside your network? Use the one its traffic has when it exits that network, which is a public address. An internal address from a private range, `10.0.0.0/8` being one example, is the wrong choice. The reason is that Anthropic checks the public IP address of each covered request. This public-only rule governs entries in the IP allowlist, a beta feature of Claude Platform and Claude Enterprise organizations.